`http_client` (Python), `fetch` (TypeScript) and `HttpClient` (C#) name the same Anthropic SDK setting in three languages. Each replaces the HTTP client, the component that sends requests to Claude and receives the responses. You set it when you create the SDK client. In Python, with `custom_client` standing for the HTTP client you have built:

```python
from anthropic import Anthropic

client = Anthropic(http_client=custom_client)
```

Registered middleware, the SDK's request and response interceptors, keeps running with the replacement in place.